# Troubleshooting Claude Code startup exits and 400 errors with the Claude apps gateway

These entries apply to organizations that run the Claude apps gateway, the self-hosted service that stands between Claude Code clients and the model provider.

## A CI job exits as soon as Claude Code starts

**Likely cause:** the runner received managed settings meant for developer machines. When a machine's managed settings include `forceLoginMethod` and `forceLoginGatewayUrl`, Claude Code exits at startup for any session that authenticates with `ANTHROPIC_API_KEY`, `ANTHROPIC_AUTH_TOKEN` or `apiKeyHelper`.

**Fix:** remove these two keys from the runner's managed settings and leave them on developer machines only.

```json
{
  "forceLoginMethod": "gateway",
  "forceLoginGatewayUrl": "https://claude-gateway.internal.example.com"
}
```

Then configure the job against your provider directly. Signing the job in to the gateway is the wrong route, because that sign-in is a browser device flow that waits for a developer's approval.

## A signed-in developer gets an error and an exit at startup

**Likely cause:** the machine cannot reach the gateway. Sessions signed in to the gateway exit at startup with an error when it is unreachable.

**Fix:** confirm that the gateway is running and reachable from that machine, then start Claude Code again.

## Model requests return 400

**Likely cause:** in a session signed in through `/login`, the request names a model that the developer's policy doesn't grant. This can happen before the developer selects anything, since the restriction includes the model a session starts on.

**Fix:** choose a model in `/model`, where the picker is filtered to the policy's `availableModels` allowlist. A model missing from the picker is outside that allowlist, so ask the gateway administrator about the policy.